Ahead of a holiday sale, an engineer at an online toy shop wants a Python script that prints every traffic ceiling set for the shop's Anthropic organization and for its production workspace. He plans one call for each and intends to treat each reply as the whole table.

That assumption can drop rows. The reports come from the Admin API on Claude Platform, whose two rate-limit lists, `rate_limits` for the organization and `workspaces.rate_limits` for one workspace, support pagination. They should be paged like the other list endpoints. In the Python SDK, that means iterating, because the iterator auto-fetches more pages:

```python
for item in client.beta.organization.rate_limits.list(model="claude-opus-5-6"):
    print(item)

for item in client.beta.organization.workspaces.rate_limits.list("wrkspc_..."):
    print(item)
```

The `model` filter on the organization list is optional, as is `group_type`. The accessors are in SDK releases from August 26, 2026 on.